**I'm a litigator, and I assumed Anthropic's legal guide was only about deal work and contracts. Should I skip it?**

That assumption is mistaken. Anthropic's deployment guide for the legal industry, introduced on May 15, 2026, sorts its Claude use cases into four groups: in-house departments, transactional practice, litigation and disputes, and compliance and regulatory work. Transactional practice is just one of the four, and litigation and disputes has a group of its own. The guide's pre-built practice-area plugins also extend to Litigation work, and Anthropic's accompanying article, "Deploying Claude across the legal industry," listed litigation prep among the tasks for which legal teams were running Claude.